Keeping output resources apart from documentation lets Claude use a file without loading it into its context. A PowerPoint template (`assets/slides.pptx`), a brand logo (`assets/logo.png`), a typeface (`assets/font.ttf`) or a folder of HTML/React boilerplate (`assets/frontend-template/`) can each be handled this way. More generally, the category covers templates, images, icons, boilerplate code, fonts and sample documents that are copied or modified. These are the use cases that skill-creator, the skill-writing guide in the anthropics/financial-services GitHub repository, lists for a skill's `assets/` directory.